SEP-1850, titled PR-Based SEP Workflow, is a Model Context Protocol (MCP) process proposal created on 2025-11-20. It prescribes how every SEP, a proposal file in the MCP specification repository, must begin: one title heading, then six header fields.

```markdown
# SEP-{NUMBER}: {Title}

- **Status**: Draft | In-Review | Accepted | Rejected | Withdrawn | Final | Superseded | Dormant
- **Type**: Standards Track | Informational | Process
- **Created**: YYYY-MM-DD
- **Author(s)**: Name <email> (@github-username)
- **Sponsor**: @github-username (or "None" if seeking sponsor)
- **PR**: https://github.com/modelcontextprotocol/specification/pull/{NUMBER}
```

SEP-1850 has Final status and is kept as a historical record, so protocol changes made after finalization do not appear in it.